Unit tests at a parking app company must not touch the real Slack setup, so a developer is faking the reply that arrives when a toolset is removed from a channel. She needs the fake to have the right shape.

The removal is a detach in the Claude Tag API, which is in beta for Claude Enterprise organizations only. It deletes a Bundle target, meaning one attachment of a Bundle (a named set of access for Claude) to a Slack channel or workspace. The reply has three fields: `type`, `bundle_target_id`, and `id`.

```json
{
  "type": "bundle_target_deleted",
  "bundle_target_id": "btgt_011CZkZpBv9yQd6wKhAr8MnU1CZkZwPd5fSj8tMxUr3ZcH",
  "id": "btgt_011CZkZpBv9yQd6wKhAr8MnU1CZkZwPd5fSj8tMxUr3ZcH"
}
```

Her fixture should put the same `btgt_` string in both ID fields, because `id` repeats the deleted target's ID. The Bundle's own `capp_` ID, which the request sends, is not among the three fields.